`anthropic-beta` is a header that current Claude API code execution requests can omit. The three tool types `code_execution_20250825`, `code_execution_20260120` and `code_execution_20260521` all work without it, and any model that supports code execution, the sandbox for Bash commands and file operations, accepts each of the three. The legacy code execution beta headers have not been invalidated, and they continue to function as opt-ins.